# Decision guide: list or retrieve for beta resources in the Anthropic TypeScript SDK

With an ID in hand, call `retrieve` and get one object. To browse, call `list` and get a page type. Every method below hangs off `client.beta` and sends a GET request.

| Resource | Browse | One object |
|---|---|---|
| `userProfiles.eligibilityLists` | `list({ ...params })` returns `BetaEligibilityListsPageCursor` | `retrieve(eligibilityListID, { ...params })` returns `BetaEligibilityList` |
| `dreams` | `list({ ...params })` returns `BetaDreamsPageCursor` | `retrieve(dreamID, { ...params })` returns `BetaDream` |
| `organization.apiKeys` | `list({ ...params })` returns `BetaAPIKeysPage` | `retrieve(apiKeyID)` returns `BetaAPIKey` |
| `organization.externalKeys` | `list({ ...params })` returns `BetaExternalKeysPageCursor` | `retrieve(externalKeyID)` returns `BetaExternalKey` |

The collection paths, in table order, are /v1/user_profiles/eligibility_lists, /v1/dreams, /v1/organizations/api_keys and /v1/organizations/external_keys. Each `retrieve` appends the object's ID.

Three cases need more care:

- **API keys.** Their list type ends in `Page`, where the others end in `PageCursor`.
- **Tunnel certificates.** Listing needs a parent ID: `tunnels.certificates.list(tunnelID, { ...params })` reads /v1/tunnels/{tunnel_id}/certificates and returns a `BetaTunnelCertificatesPageCursor`.
- **Compliance review.** `compliance.review.notices.list({ ...params })` reads /v1/compliance/review/notices and returns a `BetaComplianceReviewNoticesPageCursor`, whereas `compliance.review.items.retrieve(itemID, { ...params })` reads /v1/compliance/review/items/{item_id} and returns a `BetaComplianceReviewItem`.

To write instead of read, switch to POST. `dreams.create({ ...params })`, `organization.externalKeys.create({ ...params })` and `tunnels.certificates.create(tunnelID, { ...params })` post to their collection paths and return a `BetaDream`, a `BetaExternalKey` and a `BetaTunnelCertificate`. Both `apiKeys` and `externalKeys` have an `update` method that takes the ID and a params object, posts to the single-object path and returns the key type.